**I'm new to the Claude API and trying to list where a Claude Tag Bundle is attached in Slack. The URL has a `{bundle_id}` slot. What goes there, a name or a number?**

Neither. In the beta List Bundle Targets endpoint, `GET /v1/organizations/claude_tag/bundles/{bundle_id}/targets`, the `bundle_id` path parameter is a string containing the Bundle's identifier, and that identifier begins with the prefix `capp_`. If the value you have doesn't start with `capp_`, it isn't a Bundle identifier. In a shell script you can keep it in a variable and place it in the path:

```
https://api.anthropic.com/v1/organizations/claude_tag/bundles/$BUNDLE_ID/targets
```

The response then lists the organization-owned Slack channels and Slack workspaces for that one Bundle.